**Q: Someone archived a vault, and now one of our schedules on self-hosted Claude Managed Agents shows as paused though nobody paused it. Are the two related? How do I see what went wrong?**

They're very likely related. When something that a schedule uses is archived or missing, and a vault is one example, the self-hosted server refuses the run and pauses the schedule itself.

To diagnose it, use the server API key to list the runs that have errors. Each error is your starting point for fixing the scheduled deployment, the object that starts a session at set times, so that it can start sessions again. Bring in whoever created it, because only the creator can update a scheduled deployment or unpause it.